Deliveries keep timing out at a genealogy site. Its Python route receives the notice that a record-matching agent has started, works through the whole job, and only then replies.

The route belongs to a Claude Managed Agents self-hosted worker, woken by the `session.status_run_started` webhook. A session run lasts longer than the webhook delivery timeout, so a handler that awaits the drain (the loop that empties the environment's work queue) cannot answer in time. The handler should acknowledge the delivery and start the drain in the background:

```python
# Wrong: the reply waits for the session run
await drain()
return {"status": "accepted"}

# Right: acknowledge now, drain in the background
asyncio.create_task(drain())
return {"status": "accepted"}
```

TypeScript uses a detached promise for this, and Go uses a goroutine off `context.Background()`. One condition remains after the reply goes out: the process has to stay alive until the drain has finished.